**Reviewing a pull request with a hand-coded Claude tool loop. Which API fields should I check that it handles?**

Five elements make up the tool-use protocol on the Claude API, and they work as a review checklist:

- `stop_reason`: the response field that the loop checks. The value `"tool_use"` means a tool call is needed.
- `tool_use` blocks: content blocks holding the tool name, a unique `id` and the structured `input`. The code should process all of them in a response.
- `tool_result` blocks: what the code sends back after running each tool.
- `tool_use_id`: the field on a `tool_result` that must match the `id` of the call it answers.
- `is_error`: the flag set to `true` on a `tool_result` when the tool failed, so the error text reaches Claude without crashing the loop.